**Briefing in questions and answers: Cortellis CMC Intelligence in the Claude marketplace**

*What is being listed?*
The Claude marketplace on claude.com carries an entry titled Cortellis CMC Intelligence. Its tagline reads: "Trusted regulatory CMC insights, powered by Clarivate's Cortellis CMC Intelligence." The entry is for an MCP connector, a link between Claude and an outside collection of content.

*Whose content does it connect to?*
The content is Clarivate's. Through the connector, Claude is joined to Clarivate's regulatory CMC content, which concerns requirements for drug products, is global in reach and is human-curated.

*How many tools does the connector provide?*
It provides a single tool:

```
Cortellis_CMC_Intelligence_Agent
```

The identifier is written with underscores between its four parts.

*For whom was it built?*
Life sciences and regulatory teams are the users for whom the Cortellis CMC Intelligence connector was designed.

*What does the listing say those teams gain?*
In the listing's words, the connector "delivers fast, transparent, and compliant insights, helping users accelerate research, reduce manual effort, and make better-informed decisions." That statement has two parts. Three adjectives describe the insights (fast, transparent, compliant), and three outcomes describe the effect on users: research moves more quickly, manual effort falls, and decisions are better informed. All six points are claims made by the marketplace listing itself.